**The full report viewer isn't on my machine. Does that mean I leave `$/run` and `spend` blank in my Claude hill-climb table?**

You can still fill them in. Both columns of the `/claude-api hillclimb` status table come from a value called `cost_usd`, and there are two ways to get it. When the full report viewer is on disk, the viewer derives `cost_usd`. When it isn't, you calculate it yourself from each result row's `model` × `usage`, using the rows in each round's `vN/results.jsonl`.

Doing the calculation matters most in exactly your setup. The lite report shows only the primary metric, so the markdown status table is the place where `$/run` and `spend` appear.